**The folder layout of my Agent Skill seems obvious to me. Why watch Claude use it?**

Your sense of what is obvious is an assumption, and Agent Skills (instructions and bundled files that Claude loads for a task) should be revised from observations of actual use. Two behaviors to watch for are these.

**Unexpected exploration paths.** Claude reads the files in an order you didn't anticipate. The structure might be less intuitive than you thought.

**Missed connections.** Claude fails to follow a reference to an important file. The links might need to be more explicit or more prominent.

Both are clues and not proof, so give Claude real tasks with the Skill loaded, note which files it reads and in what order, and base the next edit on that.